Working over SSH on a build machine with no browser, a developer for a crossword-puzzle app needs an encryption key for the workspace behind its hint generator. She has already written the key policy in a text editor.

One AWS CLI call creates the customer-managed encryption key (CMEK) for Claude Platform on AWS. She saves the policy as `key-policy.json` and runs:

```bash
aws kms create-key \
  --region <REGION> \
  --description "Anthropic CMEK" \
  --key-usage ENCRYPT_DECRYPT \
  --policy file://key-policy.json
```

`<REGION>` becomes the key's region, which must be the workspace's region, and the key must be created in the AWS account that hosts the organization. `--policy` loads her JSON file as the key policy. From the output she copies `KeyMetadata.Arn`, the value needed when the key is added in the Claude Console.